A training lead planning a company-wide launch assumes that only developers will pick up the new AI tools, and she asks whether other firms found the same. World Wide Technology (WWT) found uptake wider than its leaders expected. In Anthropic's case study on WWT, Chad Bockert, SVP of WWT's AI Transformation Office, said: "I don't think we fully anticipated the adoption that we would see across the workforce with Claude, especially around Cowork." Claude Cowork was one of the tools every WWT employee received at a workforce AI summit in April 2026, along with Claude Code and Claude's premium models. Engineers had started in February. WWT encouraged employees to experiment, and they found hundreds of uses, from preparing quotes to researching customers. Monthly Claude users rose from a couple hundred in the first month to about 9,000.